**Q: The same Claude model has a different ID on Bedrock than on the Anthropic API. How do I tell the Claude apps gateway which ID goes where?**

Use the `models:` section of `gateway.yaml`. Each entry has an `upstream_model:` map whose keys are the `name:` values of your upstreams and whose values are the ID each one should receive. For Claude Opus 4.8 with upstreams named `bedrock-pt`, `bedrock-od`, and `anthropic-fallback`:

```yaml
models:
  - id: claude-opus-4-8
    label: Claude Opus 4.8
    upstream_model:
      bedrock-pt: arn:aws:bedrock:us-east-1:111111111111:provisioned-model/abcdef
      bedrock-od: us.anthropic.claude-opus-4-8
      anthropic-fallback: claude-opus-4-8
```

Here the first Amazon Bedrock upstream gets a provisioned-throughput ARN, the second gets the on-demand ID, and the direct Anthropic API upstream gets `claude-opus-4-8`.